**Sharing area-specific Claude Code procedures with everyone who clones**

For a new teammate to receive an area's Claude Code procedures simply by cloning, those procedures have to be in version control beside that area's code. In a single large tree, organize them by subsystem, so the skills for `src/db/` go in `src/db/.claude/skills/`. In a monorepo, each package can hold a set of its own, as in `packages/api/.claude/skills/`. Either way, the committed folders contain per-directory skills.